"Full human review of flagged" is one of the trust levels that the `ai-tool-handoff` skill, in the corporate-legal plugin of Anthropic's `claude-for-legal` repository, applies to results from a bulk-review tool like Luminance or Kira. The tool narrows the universe of documents, and a human then reads every document it flagged. The skill illustrates this with 500 documents reduced to 80 that have change-of-control clauses: the human reads all 80, and the tool has saved the time of reading the 420 clean ones.